A data engineer at a retail chain works inside a Google Cloud project and signs in with `gcloud`. He has to revise a note in a Claude memory store and wants to know where the request goes and how to authenticate it.

On Google Cloud (Anthropic managed), the beta Update a Memory call is sent to `claude.googleapis.com`. The URL names his project, the `global` location and his workspace, followed by `/invoke` and the memory store route. The bearer token comes from `gcloud auth application-default print-access-token`:

```bash
curl https://claude.googleapis.com/v1/projects/$ANTHROPIC_GOOGLE_CLOUD_PROJECT/locations/global/workspaces/$ANTHROPIC_GOOGLE_CLOUD_WORKSPACE_ID/invoke/v1/memory_stores/$MEMORY_STORE_ID/memories/$MEMORY_ID \
    -H 'Content-Type: application/json' \
    -H 'anthropic-version: 2026-10-21' \
    -H 'anthropic-beta: agent-memory-2026-07-22' \
    -H "Authorization: Bearer $(gcloud auth application-default print-access-token)" \
    -d '{}'
```

The version header is `2026-10-21` and the beta header is `agent-memory-2026-07-22`. He puts the revised text in the `content` body parameter in place of the empty object.